**Q: I'm modeling costs in a spreadsheet. What multiplier should I use for "cache rewrite versus cache hit" on Claude?**

No single multiplier works, so give each model its own row. A write to the 5-minute prompt cache costs 1.25x the input price, while the read price depends on the model. At list prices:

| Model | Cache read (x input price) | Rewrite cost versus a read |
| --- | --- | --- |
| Claude Haiku 5.5 | 0.1x | 12.5 times |
| Claude Opus 5.5, Claude Sonnet 5.5 | 0.05x | 25 times |
| Claude Fable 5.1, Claude Fable 5.2, Claude Mythos 5.1, Claude Mythos 5.2 | 0.025x | 50 times |

Apply the multiple to the part of the prefix that a cache-invalidating change affects, since that part is written again instead of read.